**What is solstone, and what does it have to do with Claude?**

solstone is a personal journal platform, and it is open source. Its connector, listed in the Claude marketplace at claude.com/marketplace/plugins/solstone, links Claude to a user's solstone journal so that Claude can work from it. That journal holds the user's people, projects and conversations, and it is kept on the user's own computer. The marketplace listing sums up the idea in one line: "let Claude work from your solstone journal: the people, projects and conversations, kept on your own computer."